Suppose an application on Claude Platform handles mostly easy requests, sees a hard one now and then, and needs to cut latency or cost. Switching thinking off would make Claude answer even the hard request with no reasoning first, and many Claude models refuse that setting anyway. The better opening move leaves Claude room to reason on the occasional difficult input while speeding up the rest: lower the effort setting.